Dariela maintains an internal dashboard that lists what each team member is allowed to do in the company's Claude organization. She already has the identifier of one particular role and wants that role's details on a single screen, without wading through anything else.

The Claude API has an endpoint for exactly this: Get Compliance Role. It retrieves one role belonging to one organization. The request uses the GET method, and both the organization and the role are named in the path:

```
GET /v1/compliance/organizations/{org_uuid}/roles/{role_id}
```

Dariela replaces `{org_uuid}` with her organization's UUID and `{role_id}` with the identifier she holds, then sends the request to `https://api.anthropic.com`. A successful call answers with status 200 and a JSON object describing that one role, including its name, its description and its timestamps, which she can render directly on the dashboard page.